**Predict the output: three ways to print a Claude reply in PHP**

All three variants start from the same request, made with Anthropic's official PHP SDK against the Claude API. The constructor is empty because `Anthropic\Client` finds `ANTHROPIC_API_KEY` in the environment, or uses another configured credential such as an `ant auth login` profile.

```php
use Anthropic\Client;

$client = new Client();

$message = $client->messages->create(
    model: 'claude-opus-5-6',
    maxTokens: 16000,
    messages: [
        ['role' => 'user', 'content' => 'What is the capital of France?'],
    ],
);
```

`$message->content` is an array of blocks of mixed classes (`TextBlock`, `ToolUseBlock`, `ThinkingBlock`). For the exercise, suppose it holds one `ThinkingBlock` followed by two `TextBlock` entries. Decide what each variant does before reading on.

```php
// A
echo $message->content[0]->text;

// B
foreach ($message->content as $block) {
    if ($block->type === 'text') {
        echo $block->text;
    }
}

// C
foreach ($message->content as $block) {
    if ($block->type === 'text') {
        echo $block->text;
        break;
    }
}
```

**A throws.** The entry at index 0 is a `ThinkingBlock`, and `->text` on a first block that is not a `TextBlock` fails. This ordering is realistic, since a thinking block can lead the array when extended thinking is enabled, and on Claude Opus 5.6 thinking is always on.

**B prints both text blocks.** The type check skips the thinking block and echoes the two remaining entries in order.

**C prints one.** The `break;` ends the loop right after the first text block, wherever in the array it appears.